**Q: I do a lot of chart and order book reading. If I add Revolut LTD.'s Revolut X plugin to Claude, will I have market data to work with, like candles and trades?**

You will. Analyzing markets is one of the four things the Revolut X plugin in the Claude marketplace is described as doing, and six of its tools cover market data: `get_currencies`, `get_currency_pairs`, `get_order_book`, `get_tickers`, `get_candles` and `get_public_trades`. For chart reading, `get_candles` is the one named for candle data, and `get_order_book` is the order book tool. `get_public_trades` and `get_tickers` are named for public trades and tickers, while `get_currencies` and `get_currency_pairs` cover the currencies and pairs. You request this data through natural language in Claude.